A reviewer on an infrastructure team asks a direct question: on these managed laptops, is every shell command in a Claude Code session confined?

Not every one. Under the `sandbox` block of Claude Code's HIPAA settings example in the anthropics/claude-code repository, the Bash commands Claude runs start in the sandbox, and Claude Code (local mode) exits at startup if the sandbox can't start. Only managed settings can list the hosts that sandboxed commands reach, and credential files and variables are hidden from those commands.

Two kinds of command run outside the sandbox: those that match a developer's own `excludedCommands` entries, and those a developer types at the `!` prompt. To test the confinement on a managed computer, the reviewer can ask Claude to run a command that should fail:

```
curl https://example.com
```